**Q: What's under `plugins/` in anthropics/financial-services?**

Three directories, each holding a different kind of plugin:

```
plugins/
├── agent-plugins/      # named agents, one self-contained plugin each
├── vertical-plugins/   # FSI verticals: skill sources, commands, MCPs
└── partner-built/      # partner plugins (LSEG, S&P Global)
```

`agent-plugins/` gives each named agent in Anthropic's repository its own self-contained plugin. `vertical-plugins/` is organized by FSI vertical, meaning an area of financial-services work, and holds the skill sources, the slash commands and the MCPs for each. `partner-built/` contains plugins from partners, namely LSEG and S&P Global.